**`NotOffered` and `Unavailable` in the `shopping_agent` package**

`NotOffered` and `Unavailable` are both defined in `backend.py`, alongside `StorefrontBackend`, in the `shopping_agent` package of Anthropic's anthropics/commerce-agents repository. They name two separate situations:

```
NotOffered    one item or seller not served
Unavailable   in the catalog, out of stock
```

An `Unavailable` item does exist in the catalog and lacks only stock, while `NotOffered` covers an item or a seller that is not served.